**Q: Anthropic Go SDK: how do I see all our federation rules and retire one? Can't find `Delete`.**

`client.Organization.Federation.Rules` has no `Delete` method. The one to use is `Archive`, which takes a context and the federation rule ID, sends POST /v1/organizations/federation_rules/{federation_rule_id}/archive, and returns a `*anthropic.FederationRule`.

To see the organization's rules, call `List` with an `anthropic.OrganizationFederationRuleListParams` query. It performs GET /v1/organizations/federation_rules, and the result type is `*pagination.PageCursor[anthropic.FederationRule]`, a page of rules rather than a plain slice.

```go
// client is your SDK client; ctx is a context.Context.
var query anthropic.OrganizationFederationRuleListParams
page, err := client.Organization.Federation.Rules.List(ctx, query)

archived, err := client.Organization.Federation.Rules.Archive(ctx, federationRuleID)
```

Both methods also return an `error` as their second value.